Camera-gear buyers in Shanghai, Osaka, Busan and Jakarta will soon get a spec-comparison chatbot. Its developer assumes Asian languages will trail English by a wide margin and is budgeting for a separate translation layer.

Claude handles these languages directly, and Anthropic's zero-shot results on Global-MMLU (MMLU extended to 42 languages) show the size of the gap. Scores are percentages of each model's own English result, measured with adaptive thinking at `max` effort:

| Language | Claude Fable 5.2 | Claude Opus 5.6 | Claude Sonnet 5.6 | Claude Haiku 5.5 |
| --- | --- | --- | --- | --- |
| Chinese (Simplified) | 99.6% | 99.2% | 98.9% | 97.7% |
| Japanese | 99.5% | 99.0% | 98.7% | 97.4% |
| Korean | 99.6% | 99.0% | 98.5% | 97.0% |
| Indonesian | 99.4% | 99.2% | 98.6% | 97.1% |

Read these down a column, because they aren't a ranking of models, and treat differences below about 1 percentage point as noise. The developer names the reply language in the system prompt and tests with real questions.